A product manager types "API redesign" into a search across her company's tools, forgetting that two separate efforts go by that name. Anthropic's enterprise-search plugin covers this case in its search skill: when a query could mean multiple things, Claude is told to ask one clarifying question before it searches. The skill's example lists the possible readings by number and closes with an open option:

```
"API redesign" could refer to a few things. Are you looking for:
1. The REST API v2 redesign (Project Aurora)
2. The internal SDK API changes
3. Something else?
```

The instruction calls for a single question, asked ahead of any search. The final "Something else?" entry leaves the manager room to answer when neither listed reading is the one she meant.